**A warning that says the link to the folder couldn't be cleared**

Tomasz runs Claude Code with transcript writes suppressed. He deleted the directory of a finished git worktree (a separate checkout with its own branch), then resumed that session interactively. The message told him the binding could not be cleared, and he wonders whether something broke.

The binding is the tie between a session and its worktree. When Claude Code drops that tie during a resume, it records the clear in the session transcript. That happens when the worktree directory is gone and when Claude Code refuses the binding as unsafe.

Because Tomasz suppresses transcript writes, the interactive message changes: it states that the binding could not be cleared and that Claude Code will re-check the worktree on a later resume. He should expect that check the next time he resumes this conversation. With transcript writes left on, the clear is recorded.